A platform engineer already monitors several AI models and does not want a new one to need separate tooling. Cox Communications handled this by accessing Claude through Amazon Bedrock. In the June 29, 2026 Claude case study, Matthew Shorts, who runs Cox's infrastructure organization, said he chose it because it extended Cox's existing footprint and fit the security and observability principles already in place. Cox could apply the same tooling and governance it used for other models, including open-weight models it runs and fully controls on-prem. "We have a strong runtime security requirement, so we can view all calls in and out and potentially jump in and stop if it starts to drift from standards," Shorts said. Drift could mean straying off-brand or against the company's data-protection rules.